**`AsyncAnthropic(auth_token=environment_key)` on the poller host**

`AsyncAnthropic(auth_token=environment_key)` builds the Python client that claims work for per-session sandboxes in self-hosted Claude Managed Agents (beta). It runs on the host, where the environment key stays. The loop launches one sandbox per claimed item through your own function, here `launch_container`:

```python
environment_key = os.environ["ANTHROPIC_ENVIRONMENT_KEY"]
environment_id = os.environ["ANTHROPIC_ENVIRONMENT_ID"]
async with AsyncAnthropic(auth_token=environment_key) as client:
    async for work in client.beta.environments.work.poller(
        environment_id=environment_id,
        environment_key=environment_key,
        auto_stop=False,
    ):
        await launch_container(work)
```

The poller gets `auto_stop=False` because the stop call belongs to the sandbox that was launched.